`anthropic.RateLimitError` and `anthropic.EnforcedSpendLimitReachedError` in the Claude API Python SDK (latest version) don't match error events, the errors that the API sends inside a stream that has already started. The first class covers an HTTP status (429) and the second covers one error code, `enforced_spend_limit_reached`. An error event's status is the stream's 200 or is missing, and the SDK raises it as `anthropic.APIStatusError`. Its `e.type` attribute holds one of the error types documented for HTTP errors, for example `"overloaded_error"`.